**Preemptively adding the Opus checkpoint on day one**

*New project, `claude-opus-5-5` executor, advisor tool on. I'll include the checkpoint block just in case. Any harm?*

There is a cost, so leave it out. The checkpoint block is system prompt text that makes an Opus executor consult the advisor (the stronger model behind this beta tool) before its first state-changing action and on design questions. In Anthropic's testing, a close variant lifted pass rates by roughly 7 to 10 percentage points on tasks where Opus had been under-calling. It also made Opus over-call on tasks whose first action needs no planning, and a mixed workload ended up roughly flat. Run without it, and add it only if you observe Opus skipping the advisor where a consult would have helped.